A one-person tax consultancy run by Dmitri depends on five subscriptions: one for client records, one for proposals, one for project boards, one for timesheets and one for billing. Copying the same client name between them wastes his afternoons, and he wants a single home for all of it.

Bonsai, available as a plugin in the Claude marketplace, describes itself as "the all-in-one CRM and business tool for freelancers, solopreneurs, and consultants." A CRM is a system for keeping client records. According to Bonsai, the product puts clients, proposals, projects, time and invoices in one place, so a separate app isn't needed for each. Those five things line up with Dmitri's five subscriptions. Once Bonsai is connected to Claude, he can handle that work by asking, as in "Add Alex Rivera at Acme as a contact."